**Lifespans of YouTube's cookies on .anthropic.com and .claude.com**

Seven third-party cookies from YouTube are used on .anthropic.com and .claude.com, and Anthropic files them under Necessary, the category a visitor cannot decline. Sorted by duration, the session-length cookie is `YSC`. Four cookies last 6 months: `VISITOR_INFO1_LIVE`, `VISITOR_PRIVACY_METADATA`, `__Secure-YNID` and `__Secure-ROLLOUT_TOKEN`. The longest lifespan, 13 months, applies to `__Secure-YENID` and `__Secure-YEC`.